**New to this. I keep pasting "answer with Python examples" at the top of every user message to Claude. Surely there's a cleaner spot for that?**

There is: the system prompt, which is the text that tells Claude its role and how to respond. In the Anthropic Python SDK, it is a top-level parameter of `client.messages.create` named `system`. It sits next to `model`, `max_tokens` and `messages` in the call:

```python
response = client.messages.create(
    model="claude-opus-5-6",
    max_tokens=16000,
    system="You are a helpful coding assistant. Always provide examples in Python.",
    messages=[{"role": "user", "content": "How do I read a JSON file?"}]
)
```

With the instruction moved into `system`, the user entry in `messages` holds only the actual question for the Claude API.